A crop-planning assistant serves Claude to farm cooperatives through Amazon Bedrock. Its newest engineer is asked to attach a cooperative's AWS project to Anthropic's record of that cooperative, and he plans to use his own everyday credential.

He needs an Organization Admin's credential for this step. In Enterprise Frontier Safeguards (EFS), which keeps retained prompts and responses in storage the customer controls, each end customer has a Bedrock project and a user profile that identifies them to Anthropic. One Anthropic endpoint links the two:

```text
POST /v1/user_profiles/{profile_id}/providers/aws/bedrock_workspaces
anthropic-beta: user-profiles-bedrock-workspaces-2026-10-21
```

The profile's ID goes in the path. The body carries `workspace_arn`, which is the project's ARN, and `application_token`, which is the token AWS issued for that project. The beta header shown above accompanies the call. Anthropic's SDK has no method for this endpoint, so he sends it as a custom request.